**I copied a `-CAfile data/ca.crt` verify command from a colleague, but we bring our own CA on Docker Compose. Same command?**

Your colleague's version fits a Claude Enterprise MCP tunnel whose certificate authority (CA) was created by the setup component. It runs in the deployment directory:

```bash
sudo openssl verify -no-CApath -no-CAstore -CAfile data/ca.crt data/tls.crt
```

Since you supplied the CA and its key, check the stored server certificate against the new `ca.crt` that you created. Stay on the host where setup ran, change to the directory with that file, and replace `/path/to/mcp-tunnel` with the deployment directory:

```bash
sudo cat /path/to/mcp-tunnel/data/tls.crt | openssl verify -no-CApath -no-CAstore -CAfile ca.crt
```

Both commands confirm that the CA signed `tls.crt`. Anything other than `OK` means that you revoke nothing.